Skills in Claude Code extend it with a team's expertise and workflows. A skill is a folder of instructions, scripts, and resources, and it can be installed via plugins from the `anthropics/skills` marketplace or manually by adding it to `~/.claude/skills`. Claude loads installed skills automatically when they are relevant, and teams can share them through version control. For building custom agents, the Claude Agent SDK provides the same Agent Skills support.